**Outline of an `# API Reference` file in an Agent Skill**

`# API Reference` is the title of Anthropic's example of a long reference file, a supporting document that an Agent Skill links from `SKILL.md`. Directly under the title sits a `## Contents` heading with five bullets. The body follows as `##` sections whose names match those bullets, starting with authentication and setup.

```markdown
# API Reference

## Contents
- Authentication and setup
- Core methods (create, read, update, delete)
- Advanced features (batch operations, webhooks)
- Error handling patterns
- Code examples

## Authentication and setup
...

## Core methods
...
```